**Two status codes with one cause**

Logs for a library cataloguing tool show that a school district's requests began failing after its account was unlinked. Some failures are 403s and some are 401s, and the developer suspects two separate bugs. The tool charges Claude usage to districts through Linked billing (Claude Platform OAuth, a beta service).

Both errors can come from the unlink. A request that bills an unlinked customer gets `403 user_profile_billing_not_authorized`. When the request is sent with the customer's access token, it can get `401 authentication_error` instead, since the connection's OAuth tokens stop working after an unlink. The error handler should recognize both for an unlinked customer.

If the developer wants the district's remaining books catalogued anyway, requests can use `bill_to: "self"`, which serves the customer at the developer's own cost. Billing the district again requires a new approval and an exchange of its code.